**What happens to my prompt cache when thinking blocks get dropped?**

*We lean on prompt caching with Claude Haiku 5.5 on the Claude API, and we're about to turn on `"drop_block"`.*

The cache is invalidated from the first dropped block onward. That is one of several costs of setting `thinking.block_binding.prefix_mismatch_behavior` to `"drop_block"` (beta header `anthropic-beta: thinking-binding-controls-2026-08-01`), which makes the API discard invalid thinking blocks instead of returning the "bound to a different conversation" 400 error.

Claude Haiku 5.5, like the other models with preserved thinking, can spend more output tokens working out reasoning it can no longer read. Output quality and latency can be affected as well. When something changes on every turn, the increase repeats on every turn. Run evals on your own workload before you rely on the setting.